Async tools in Claude Managed Agents let the agent keep working while tool calls run, and they come with two consequences to weigh. They change how the client must answer tool calls, so leave them off for a client that already exists until it has been updated for them. They can also add runtime and token cost to a session.